A journalist covering AI in cybersecurity wants to know what jobs a vendor really hands to a language model. Anthropic's case study on Stairwell lists three ways that Claude enhances Stairwell's security platform. Under Threat Analysis, security analysts use Claude on detailed technical reports about suspicious file behaviors and get clear, actionable summaries of complex findings. Under Code Intelligence, Stairwell's team uses Claude internally for code generation and codebase search. Under Security Reporting, Claude turns raw security data into accessible reports so that teams can quickly understand threats and respond to them. Core malware detection itself is handled by Stairwell's proprietary Maleval system.